An engineer at a virtual events company is drafting a technical plan. The host's toolbar needs camera, microphone, sharing, chat, participant management, recording, live streaming, phone features and captions. She wants a single list of the entry points.

The Zoom Video SDK groups these as Level 1 core helpers, which the Zoom plugin's Windows guide (anthropics/knowledge-work-plugins) describes as controlling your own streams. Each is obtained from the root `IZoomVideoSDK` object through a getter. There are ten: `getVideoHelper()`, `getAudioHelper()`, `getShareHelper()`, `getChatHelper()`, `getUserHelper()`, `getRecordingHelper()`, `getCmdChannel()`, `getLiveStreamHelper()`, `getPhoneHelper()` and `getLiveTranscriptionHelper()`.

Each getter returns a pointer to its own interface; `getRecordingHelper()`, for instance, returns `IZoomVideoSDKRecordingHelper*`. Watching other participants' video is a separate path that runs through user objects, so her plan should keep it apart from this toolbar list.